# Default values in MCP elicitation: what SEP-1034 changed

Elicitation is the Model Context Protocol (MCP) mechanism that lets a tool ask the user for information at the moment it is needed. The server describes the fields it wants in a schema, and the user supplies the values. According to the proposal SEP-1034, this on-demand approach is a way to avoid complex API designs, because a tool no longer has to fall back on convoluted parameter handling.

SEP-1034 is titled "Support default values for all primitive types in elicitation schemas". Tapan Chugh authored it, it was created on 2025-07-22, and it is a Standards Track proposal with Final status.

When the proposal was written, `BooleanSchema` was the only elicitation schema that accepted a default. A server could preset a true-or-false field, but it had no way to suggest a value for a text input, a number or a choice from a list. Users therefore typed obvious information by hand, even when the server could have pre-populated it. SEP-1034 extended default support to the three remaining primitive types: `StringSchema`, `NumberSchema` and `EnumSchema`.

The design copied what `BooleanSchema` already did with `default?: boolean` and introduced no new mechanism. Defaults were made optional to preserve backward compatibility, and the client side was meant to stay simple. A working implementation needed roughly 10 lines of client code to display defaults.

Because SEP-1034 is Final, its text is preserved as a historical record of the design as accepted. It does not reflect protocol changes made after finalization. Authoritative requirements come from the current MCP specification and its changelog.